# Reply to a capacity planner about self-hosted Claude Managed Agents 0.20.0

You asked which numbers belong in the forecast for our Kubernetes upgrade to self-hosted Claude Managed Agents 0.20.0. There are four.

**6 GiB per server.** Our namespace has a quota that caps memory. It has to allow 6 GiB for each server, or the server doesn't start. The alternative is a chart value, placed outside `server.config`, that retains the old limits on memory and session size:

```yaml
server:
  resources:
    limits:
      memory: 4Gi
```

**One more model request per fetch.** Release 0.20.0 added a model request to each `web_fetch` call, and our inference provider bills it. The tool also began refusing URLs that don't come from certain sources, so agents that get a URL from a system prompt need it in a user message.

**Up to 1,000 agents per workflow run.** Dynamic workflows became the default in 0.20.0, and an agent whose `multiagent` type is `multiagent_20261001` can start a run that nobody requested. I propose setting `workflows.enabled` to `false` for now. The reason goes beyond cost: after the first run, our only rollback is a backup restore, which loses later writes. If we enable workflows once we commit to 0.20.0, we must limit what a run spends.

**No ceiling on replies in some turns.** A turn that calls sandbox or custom tools no longer stops at 500 model replies. Each unattended session therefore gets a session budget. Budget amounts are in cents, so "500" is $5 and "2000" is $20.